A maintenance lead has been told that hundreds of records failed to match between systems. A bare total gives her nothing to act on, and she wants to know what the write-up will show.

The data-consolidate skill in the Claude for Manufacturing plugin holds that a count on its own is not a finding. It sorts join failures into eight mismatch classes, and every class that fired gets its own block in the data quality report. Each block contains:

- the class name in plain language, not the class number
- how many records it affects, and how many records would join if the fix were applied
- two or three real example rows, before and after
- the proposed correction, or an explicit statement that the class has no automatic fix
- what it means for the plant, in one line